**Q:** I turned the **Claude Code** switch on for our organization in Claude for Government, so it must be enabled for everyone. Yet one person still gets the 403 "may not be enabled" exit. How do I find what's turning it off?

**A:** The switch can be off at the tenant, organization, or directory group level, and being off at a level that applies to the user is the likely cause of that exit. Open **Compare config across levels** on the **Config** page, which shows which level turns the switch off. Turn **Claude Code** on under Product availability at that level, or at the tenant level use **Reset to default** so each organization's own switch decides. Then have the user start Claude Code again. Claude Code is in early access in Claude for Government.